On Monday morning, an account manager at an advertising agency has to write a follow-up email and cannot remember what was settled with a client last week. The call was captured in Vibe AI, and he has added the Vibe AI plugin from the Claude marketplace. The plugin's listing gives an example that matches his problem: ask Claude "what did we decide in Thursday's client call". The listing says that the answer comes from the user's Vibe AI record, meaning the material from meetings and calls captured with Vibe Bot, Vibe Dot, or the Vibe AI app. The example is an ordinary question that names a day and a kind of call, with no tool name in it. He types it to Claude in those words and drafts his email from the decisions that come back.